**MCP in Claude Code**

MCP connects Claude Code to external tools such as GitHub, Linear, Slack, a database or an observability stack, so Claude can read issues and query data. An issue tracker is a common first connector. To wire up a server, add a `.mcp.json` at the project root or use:

```
claude mcp add
```

Each entry names a server package plus any environment variables, usually an auth token. Restart Claude Code, then run `/mcp` to confirm that the server is connected.